Fixed role names, such as `anthropic-efs-ingest`, mark an Amazon S3 setup whose bucket shouldn't be registered again after its default encryption key changes. In Enterprise Frontier Safeguards (beta), the remedy for customer-owned storage with IAM roles named this way is a new bucket. Create it with the setup file, and don't repeat the registration of the old one.